**Q: Can I just paste retrieved documents into the prompt one after another, or did Anthropic's Pinecone example use some structure?**

It used an XML-style template. The Claude Cookbook's Pinecone RAG (retrieval-augmented generation) tutorial, dated February 18, 2024 and written for claude-2.1, describes it as a search template Claude was trained with. Each result becomes an `<item index="N">`, numbered from 1, holding a `<page_content>` element with the text. Newlines join the items, and `<search_results></search_results>` tags wrap the whole set. The Python function:

```python
def format_results(extracted: list[str]) -> str:
    result = "\n".join(
        [
            f'<item index="{i + 1}">\n<page_content>\n{r}\n</page_content>\n</item>'
            for i, r in enumerate(extracted)
        ]
    )
    return f"\n<search_results>\n{result}\n</search_results>"
```

The statement about training comes from that 2024 tutorial for claude-2.1.